CreateAgent (`POST /v1/agents`) is the first call of every flow in Claude Managed Agents, a beta feature that uses the header `anthropic-beta: managed-agents-2026-04-01`. The operation creates an agent, which is a saved agent configuration. Sessions depend on it: a session requires an agent that was created beforehand, so CreateAgent comes before CreateSession (`POST /v1/sessions`). In the Python and TypeScript SDKs the method is `client.beta.agents.create`, and in Go it is `client.Beta.Agents.New`.